For an onboarding slide, a solutions engineer at a yacht-charter booking tool needs one row per permission of the role that checks a customer's Amazon S3 bucket, shaded by whether Anthropic was using it.

The Enterprise Frontier Safeguards (EFS) Terraform setup file on Claude Platform supplies both columns. The `anthropic-verify` policy, which serves "Test setup" and later checks, has nine statements.

Four carry no special note: `ProbeUnderVerifyPrefix`, `ListVerifyVersions`, `ReadBucketConfiguration` and `EncryptAndDecryptThroughS3`.

Five are marked as calls that Anthropic did not make when the file was written, granted so that a later use needs no update: `ReadInventoryManifests`, `ListInventoryReports`, `ReadBucketTags`, `ReadIntelligentTieringConfiguration` and `DescribeBucketKey`.

The shading should be labeled "not called when the file was written", because the note describes that moment only. The engineer builds the slide from the review-only copy, while customers run only the file from the **Connect storage** dialog box.